The Mary plugin for Claude, which lets users extract, interrogate and verify the fact record of a matter, lists 17 tools on its Claude Marketplace page. In alphabetical order they are:

- `analyze_bank_statements`
- `ask_fact_explorer`
- `assistant_reply_to_elicitation`
- `assistant_wait_for_run`
- `create_chronology`
- `draft_document`
- `export_workspace`
- `get_audit_trail`
- `get_document_index`
- `get_draft_templates`
- `get_matter_summary`
- `get_workspace`
- `query_workspace`
- `render_search_results`
- `render_workspace`
- `search_matters`
- `search_workspaces`